**`${CLAUDE_PLUGIN_DATA}` and plugin agent frontmatter in Claude Code**

`${CLAUDE_PLUGIN_DATA}` is a variable for a Claude Code plugin's persistent state, and that state survives plugin updates. It was added in version 2.1.78 (March 17, 2026), which also made `/plugin uninstall` prompt before deleting the data. In that version, agents shipped inside plugins gained frontmatter support for three keys: `effort`, `maxTurns` and `disallowedTools`.